Seven add-ons appear in the report for an airline catering team's Slack setup, yet one was deleted last month and another entry doesn't resemble an ID. The developer suspects corrupt data.

The data is probably fine. Get Bundle Plugins, part of the Claude Tag API (beta, Claude Enterprise organizations only), reports what a Bundle holds. A Bundle is a set of instructions and access attached to Slack channels or workspaces. The response doesn't reveal whether any given plugin loads, and it can include:

* plugins hidden from members sometime after being added
* plugins that stopped loading after deletion, after content scanning withheld them, or after being hidden with their marketplace
* values saved through claude.ai that aren't plugin IDs

The report should label entries "held", not "working". When the developer later calls Update Bundle Plugins, every one of these entries may be returned unchanged in `plugin_ids`.